**Giving Claude a standing role**

Kenji runs a bicycle repair shop's online help desk. His app pastes the same paragraph of instructions at the top of every customer question so that Claude acts like a mechanic, and the instructions get mixed in with what customers type.

The `system` parameter of the beta Messages API is the place for that paragraph. It holds the system prompt, which provides context and instructions to Claude, such as a particular goal or role. The value can be a string or an array of text blocks.

```json
{
  "system": "You are a bicycle mechanic helping customers diagnose repairs.",
  "messages": [
    {"role": "user", "content": "My chain skips when I pedal hard."}
  ]
}
```

Here `system` is a separate body parameter beside `messages`, so Kenji's `user` messages contain only the customer's own words.